An event-catering group on Claude Enterprise is building an internal handover page. When a planner changes teams, the page should list that person's conversations, uploaded menus and shared workspaces, next to a timeline of who created what. The developer wants to know which single kind of credential reaches all of that.

The Compliance API offers full access through a Compliance Access Key (`sk-ant-api01-...`). It covers the Activity Feed, which records who did what and when, plus chats, files, projects, sessions, users, organization metadata and organization settings. The primary owner or an organization owner creates the key in claude.ai, so the developer sends the request to one of them. A Console Admin API key from Claude Console is the type meant for Activity Feed access, and content endpoints such as chats and files answer it with a 403.